**Upgrade versus downgrade in preserved thinking**

Upgrade and downgrade are the two directions of a model switch in a Claude API conversation. As of 2026-09-03, direction governs whether earlier reasoning in `thinking` blocks gets used, and the request succeeds either way. On an upgrade to Claude Fable 5.1, blocks from Claude Opus 5 or Claude Fable 5 are kept and fed to the model. On a downgrade from Claude Fable 5.1 to either of those, its blocks are left out of that call.